A budget analyst compares notes with a colleague at another company. Both organizations have scientists using Claude's research tools daily, but only the colleague sees that work appear under the research product's spend. The analyst's own Claude organization was set up with customer-managed encryption keys.

That setting explains the gap. In organizations with restrictions such as HIPAA or customer-managed encryption keys, use of the Claude Science plugin counts as Chat or Cowork spend, not as Claude Science spend. Elsewhere, from December 18, 2026, the rest of a reply counts as Claude Science spend once Claude uses one of the plugin's tools or skills. For the analyst's organization, the cost of plugin use is included in the Chat or Cowork figures, so Claude Science spend in Analytics does not reflect it.